**Which request parameter caps the wait for a running tool?**

*I've searched for a timeout setting on async tool calls in the Claude Messages API and can't find one.*

The limit is yours to set, in your own code. During a wait the API keeps no connection open and measures no timeout. After Claude ends its turn with calls still marked `"running"`, your application decides how long to wait for their results.

Make the limit longer than your slowest tool takes: if your test run needs 4 minutes, a 2-minute limit would cut off healthy work. Once the limit passes, end the calls. To do that, write a `failed` result that identifies the job, includes unsent output, and ends with `This tool call was stopped before it finished. Its outcome is unknown.` Stop the work itself in your code.